**Pasting a line that begins with `!` into Claude Code**

Paste a line like `! git status` into an empty Claude Code prompt and the input is treated as a shell command to run directly, exactly as if you had typed the `!` yourself. The automatic switch applies when the prompt was empty before the paste. You are now in shell mode. With the prompt empty, any of three keys gets you back out: `Ctrl+U`, `Backspace`, or `Escape`.